# Design note: a Go dashboard for one department's daily Claude spend

**Purpose.** Show a single department its daily cost in claude.ai projects, using the Usage and Cost Analytics API through the Go SDK. The department is identified by one value of a project tag, a key-and-value label on each project. Grouping by project or project tag is in beta and is open only to Claude Enterprise organizations with access to project tags.

**Narrowing the data.** The request carries a project tag filter, so only that code's rows are returned. A drill-down view swaps in a project filter to show one project.

**Daily points.** Setting `TimeBucketWidth` to `1d` produces separate rows for each day. A daily or filtered request can cover up to 31 days, so the dashboard loads one calendar month per request. Shorter buckets are out of scope, because they and other dimensions fall under separate limits on grouping by project or project tag.

**Field names.** Go and C# share these spellings:

| API field | Go and C# |
| --- | --- |
| `claude_project_id` | `ClaudeProjectID` |
| `project_id` | `ProjectID` |
| `project_name` | `ProjectName` |
| `time_bucket_width` | `TimeBucketWidth` |
| `amount` | `Amount` |
| `usage` | `Usage` |
| `cost` | `Cost` |

Snippets borrowed from other SDKs need renaming. Java and PHP both use `projectName` and `timeBucketWidth`, while Java has `claudeProjectId` and `projectId` and PHP has `claudeProjectID` and `projectID`.

**History.** Past months are not treated as fixed. A project's or tag value's total for an earlier month can change even when its rows add up, and no date marks it as final. The dashboard stores each month's report, requests the month again later, and flags rows that differ from the saved copy.